Before writing code that collects session outputs in Claude Managed Agents (beta), it is worth checking which SDK release is installed. Older releases have no type for the `files.list` parameter that filters by session, `scope_id`. A TypeScript project needs `@anthropic-ai/sdk` >= 0.88.0 to use the filter, and a Python project needs the `anthropic` package at >= 0.92.0.